An operations lead at a payer asks where the rules that turn criteria results into a verdict actually live. In the Prior Authorization Review skill from the anthropics/healthcare repository, they live in rubric.md, where the decision logic is configurable. The Intake & Assessment subskill tells Claude to read rubric.md first for the current decision policy, follow the evaluation order it specifies, apply the APPROVE, PEND or DENY actions as it defines them, and give a supporting rationale. In default mode the AI recommends APPROVE or PEND only and never recommends DENY.

Claude then displays a summary: each criterion's status (MET, NOT_MET or INSUFFICIENT) with a confidence percentage, the evidence for each, the count of required criteria met, overall confidence, and the recommendation with its rationale.